An organization that isn't a Claude Enterprise organization has no way to call the endpoints that add, read, update and delete a Bundle's credentials. Enterprise organizations can call them by sending two things with each request: an Enterprise Admin API key and the required Claude Tag headers. These endpoints belong to the Claude Tag API, which is still in beta and is identified by the beta header value `experimental-claude-tag-2026-10-21`.